**A second opinion at the moments that matter**

Devi builds internal tools for a freight company. Her agent in Claude Managed Agents drafts weekly route schedules, and she wants another model to weigh in while the plan is being formed and again before the schedule is finished. She also needs to tell her finance colleague how that help is charged.

Anthropic's August 7, 2026 changelog for Claude Managed Agents describes an advisor for this. A session can have an advisor, which is a model at least as capable as the agent's own model. The session's primary thread consults the advisor mid-turn, at moments like planning or a final review. That condition means Devi cannot pick a less capable model than her agent's for the role. For finance, the rule is that consultations bill at the advisor's rates.